**Q: No attorney-reviewed NDA positions in our profile. What happens to the NDA?**

It does not go to signature. When the practice profile lacks attorney-reviewed NDA positions, the nda-review skill in Anthropic's commercial-legal plugin (claude-for-legal repository) tells Claude not to route to signature on defaults. It treats YELLOW, the result that asks for a lawyer's eyes on specific items, as the right call, because YELLOW surfaces the NDA to a human who can decide.

Claude then offers you two ways forward. You can set the positions together with your commercial counsel by running this command:

```
/commercial-legal:cold-start-interview --full
```

Or you can route this particular NDA for attorney review.